# How to Manage Short-Lived Uploads with the Claude Files API

Suppose an application uploads a scratch spreadsheet for each task, refers to it in a Messages API request, and has no use for it the next day. The Files API (`/v1/files`) holds uploaded files, and its current response format covers this case.

**1. Drop the beta header.** The Files API left beta on the Claude API on August 19, 2026. From then on, neither `/v1/files` calls nor Messages API requests that reference an uploaded file required `files-api-2025-04-14`. Removing it matters: `/v1/files` requests that still sent it kept working but got the previous response format, and the steps below depend on the current one.

**2. Give each upload a lifetime.** Set `expires_in_seconds` at upload time.

**3. Read the expiry back.** File objects in the current format report `expires_at`, which the application can store beside the task record.

**4. List files page by page.** Header-free list requests paginate with `page` and `next_page`, so update any list-handling code written for the earlier format.

**5. Narrow the list when the IDs are known.** The list operation accepts an `ids[]` filter, which suits a check on the handful of files belonging to one task.

**6. Tidy up Skills while you are there.** If the same Messages requests load Agent Skills through the `container` parameter, the `skills-2025-10-02` header can go too, since Agent Skills and the Skills API (`/v1/skills`) left beta on the same day. That release stated that requests still sending the Skills header continued to work unchanged, so this step is less pressing than the first.